**reg-feed-watcher's three handoffs**

`reg-feed-watcher`, the feed-checking skill in the regulatory-legal plugin of Anthropic's claude-for-legal repository, passes work onward in three ways. For any "always material" item with a likely policy impact, it offers to run policy-diff, which compares the item with the user's policies. If a diff finds a gap, gap-surfacer tracks it. For any NPRM (proposed rule) classified above "skip", the comment deadline is logged automatically to the comment-tracker, provided comment tracking is enabled.